**Declaring the wait tool: `type`, `name` and options**

The wait tool gives Claude a way to wait for an async tool's result. Its entry in the `tools` of a Claude API request always has `type` `wait_20261101` and `name` `wait`.

```json
{ "type": "wait_20261101", "name": "wait", "max_wait_seconds": 600 }
```

`max_wait_seconds` is optional and states the longest that one wait can last, as an integer from `1` to `86400` seconds. The API tells Claude the value without enforcing it, so the application applies the limit. `cache_control` is optional too, as on any tool.